**PHP imports and argument names for a raw schema request**

*Porting my cURL call to the Claude PHP SDK. I assume the arguments stay `max_tokens` and `output_config`. And what do I import?*

The spelling changes. `$client->messages->create()` takes camelCase named arguments in PHP, so the token limit is `maxTokens` and the output settings are `outputConfig`. The `model` and `messages` arguments keep the names you know.

To send a raw JSON schema for structured outputs, which constrain Claude's response to that schema, import two classes from the `Anthropic\Messages` namespace. Here `$schema` is your schema as an associative array:

```php
use Anthropic\Messages\OutputConfig;
use Anthropic\Messages\JSONOutputFormat;

$message = $client->messages->create(
    maxTokens: 1024,
    messages: [['role' => 'user', 'content' => 'Extract the name: John Smith wants a demo.']],
    model: 'claude-opus-5-6',
    outputConfig: OutputConfig::with(format: JSONOutputFormat::with(schema: $schema)),
);
```

Note the capitals in `JSONOutputFormat`.